Two weeks before a product release, a marketing coordinator keeps opening a long document just to see which jobs are still unfinished. He wants that short list visible as soon as he looks at his phone.

Claude's Home Screen widgets, which Anthropic announced in beta on December 14, 2026, are meant for this. They are personal widgets for things a user wants to check quickly on a phone, such as notes for the next meeting or tasks left before a launch.

He tells Claude what he wants to see and how it should look. If he wants something changed, he asks Claude for the change. When he is happy with the widget, he adds it to his Home Screen alongside the apps he already uses.